**Just downloaded the `.tar.gz` for self-hosted Claude Managed Agents. My account uses umask 077 for everything. Anything to watch for when unpacking, and which folder do I work in?**

Change the umask before extracting. Anything stricter than `022`, including your `077`, strips the binaries' execute permission for other users, and the server container then can't start them. Set the umask to `022`, extract, and move into the `compose` directory, where the rest of the Docker Compose setup happens:

```bash
umask 022
tar -xzf <archive>.tar.gz && cd <archive>/compose
```

Replace `<archive>` with your archive's name, leaving off `.tar.gz`. If you already extracted under the stricter umask, set it to `022` and extract the archive again.